# Cheat sheet: the `messages` array in Inference hooks requests

Keep this beside the parser of an AI security server for Inference hooks (a Claude Enterprise-only feature). Every entry of `messages` has a `role`, either `user` or `assistant`, and a `content` array of blocks distinguished by `type`.

| Block `type` | Always non-null | Can be `null` when unknown |
| --- | --- | --- |
| `text` | `type`, `text` | none |
| `tool_use` | `type` | `id`, `tool_name`, `input` |
| `tool_result` | `type`, `content`, `is_error` | `tool_name`, `tool_use_id` |
| `attachment` | `type` | `file_name`, `media_type`, `size_bytes`, `text` |

**The special case.** `tool_info` says who runs or provides a tool. It sits on `tool_use` blocks in tool call frames, which organizations receive when **Validate tool calls** is on. Elsewhere it is omitted, and it is never `null`, so test for its presence.

**Reading a `tool_result`.**

- `content` is the tool's output in text form, its parts joined by newlines.
- `is_error` reports whether the call failed.
- `tool_name` repeats the tool's name, letting a policy branch on tool identity with no lookup of an earlier block.
- `tool_use_id` equals the `id` of the `tool_use` block that it answers.

**Shapes to expect.**

- Tool results belong to `user` messages, the same arrangement as in the public Messages API content model. A `user` role therefore doesn't prove that a person typed the content.
- Two messages in a row can share a role, because a turn is dropped entirely when all of its blocks are excluded.
- One `tool_use_id` can appear on several `tool_result` blocks when the application uses async tools, which answer a call first and send the output later.